**I maintain a contract management tool, and users can't find anything without opening each file. What could Claude add?**

Claude can extract important metadata from legal documents and categorize it. Metadata here means items such as the parties involved, dates, contract terms or specific clauses. Once that information is pulled out automatically, a large document set becomes easier to search, analyze and manage, so your users could look up agreements by party or date.

Contract management is one of the uses where this extraction is especially helpful. It also suits compliance checks and the creation of searchable databases of legal information. Decide up front which items you want, since Claude can have difficulty picking the right details without clear direction.